**Some status messages never reach the screen**

A data-pipeline repair agent on Claude Opus 5.6 has a system prompt asking for a plan and progress updates. The dashboard shows the plan and brief notes, but longer updates seem to be missing. The developer's code renders only `text` blocks from the Claude API response.

Claude Opus 5.6 delivers updates in two kinds of content block. The plan and most short updates come as `text` blocks. An update longer than a sentence or two comes as a progress-update `thinking` block, and these blocks are empty by default.

Rendering `thinking` blocks alone therefore won't fill the gap. The request must also send `thinking: {"type": "adaptive", "display": "updates"}` with the `thinking-display-updates-2026-08-18` beta. Each progress-update block then holds a summary of its update, and the dashboard can show it.